**Filled-in access request: a developer asks for Claude in Microsoft Foundry**

**To:** cloud platform administrators

**What I plan to do.** Call Claude models through Microsoft Foundry, which serves them with Azure-native endpoints and authentication. The project reads long inputs, and the 1M-token context window is among the features available there.

**What I need from you**

| Item | Reason |
| --- | --- |
| An active Azure subscription | It is a prerequisite, and it is where costs are managed. |
| Access to the Foundry portal, https://ai.azure.com/ | It is a prerequisite for provisioning. |
| An Azure role-based access control (RBAC) role for the Foundry resource I create | **Foundry User** or **Cognitive Services User** are examples of roles that fit. |

**Optional software on my laptop.** I would like the Azure CLI. It is not mandatory, but this command gets Microsoft Entra ID tokens for calling Claude:

```bash
az account get-access-token
```

**How requests will be sent.** Three routes exist. I can make direct HTTP requests with a tool like cURL, use the `ant` CLI, or use one of Anthropic's client SDKs, each of which supports Foundry through a platform-specific package or client class. I expect to begin with cURL and move to an SDK once the application takes shape.

**Where the charges appear.** Claude usage on Foundry is paid for through the Azure Marketplace. The unit to look for is the Claude Consumption Unit, so please tell whoever tracks spending on the subscription to expect that name.